Moving an activity-collection job to Claude Platform on AWS or Claude Models on Google Cloud (Anthropic managed) changes both its destination and its login: the platform's own base URL and credentials replace the key. When the same job calls Anthropic's Compliance API Activity Feed at `api.anthropic.com`, it identifies itself with a key such as `$ANTHROPIC_COMPLIANCE_ACCESS_KEY` and states a version. Those values travel in these headers:

```bash
-H "x-api-key: $ANTHROPIC_COMPLIANCE_ACCESS_KEY" \
-H "anthropic-version: 2026-10-21"
```